**Three boundaries of zero data retention: the product, the organization and the kind of data**

Zero data retention (ZDR) prevents Anthropic from storing customer prompts and responses at rest after the API response is returned, except where storage is needed to comply with law or combat misuse. The statement "our company has ZDR" is too coarse to tell whether a given piece of data is covered. Coverage stops at three boundaries.

*The product.* Eligibility is decided product by product. Claude Code qualifies, through either of two offerings: Legacy ZDR (legacy zero data retention) for the Claude API, or ZDR for Claude Code on Claude Enterprise. Claude for Excel is on the other side of this boundary and is not currently ZDR-eligible.

*The organization.* ZDR attaches to an individual organization rather than to the account above it. When an administrator creates a second organization under an account whose first organization has ZDR, the second one starts without it. The Anthropic account team must enable ZDR for each new organization as a separate step.

*The kind of data.* Even an eligible product in an enabled organization can produce data that ZDR leaves out. Claude Code has such a case: with metrics logging switched on, productivity data such as usage statistics is exempt and may be retained.

The boundaries can be applied one after another. Take a developer who runs Claude Code, with metrics logging on, in an organization created last week under an existing ZDR account. The product boundary is passed, since Claude Code is eligible. The organization boundary is passed only if the account team has enabled ZDR for the new organization. The usage statistics remain exempt in either case.